**People at my company keep logging into personal Claude accounts on work laptops. What can a Claude Enterprise admin do about the desktop app?**

Admins can block personal and other outside Claude accounts in Claude Desktop on managed computers, which Anthropic presents as a way to help prevent shadow IT. Other desktop controls were announced on November 5, 2026 too. Admins can set the most-used Claude Desktop settings with no device management push, and Owners can limit which workspace folders people can use with Claude. Owners manage Claude Desktop settings in Organization settings, a capability that was in beta as of that date.